Ingrid maintains a media player whose layout surprises newcomers, and she is tired of explaining to her coding assistant where each component lives whenever a new task begins.

Anthropic's November 2025 guide calls the fix giving Claude a map. In CLAUDE.md, the project context file for Claude Code, she adds a project summary and a high-level directory structure. A simple tree output works, as in the guide's example:

```
main.py
├── logs
│   ├── application.log
├── modules
│   ├── cli.py
│   ├── logging_utils.py
│   ├── media_handler.py
│   ├── player.py
```

The guide also advises including main dependencies, architectural patterns and any non-standard organizational choices. A project that uses domain-driven design, microservices or specific frameworks should say so. Claude uses this map to make better decisions about where to find code and where to make changes.